Of the two IDs in this trimmed workspace listing, channel setup needs `T01ABCD2EFG`, which Slack assigned, and not the `slws_` value:

```json
{
  "data": [
    {
      "id": "slws_011CZkZnWa7xPc3uJfZe5LgT",
      "slack": { "workspace_id": "T01ABCD2EFG" }
    }
  ],
  "next_page": null
}
```

Workspaces arrive in `data`, with `next_page` beside it. Python code needs no paging logic, since a `for` loop over the result retrieves further pages automatically. The listing comes from `client.beta.organization.claude_tag.slack_workspaces.list()` in the Python SDK, part of the Claude Tag API for Claude in Slack (beta, Claude Enterprise only).